Ingrid, a paralegal, built a first-pass contract reviewer in Claude and wants two coworkers to try it. She has been sending them her instructions in chat, and each copy comes back altered. Claude Enterprise's Skill sharing setting covers this case. Her reviewer is a skill, a folder of instructions, scripts, and resources that Claude loads when needed. With Skill sharing on, a member can share a skill directly with specific colleagues, and the same goes for a plugin the member made (a bundle of skills with components such as connectors and sub-agents). Recipients can use what is shared but cannot edit it, so Ingrid's version stays intact. The setting is on by default unless the organization has set a skills preference, so if Ingrid cannot share, its current value is worth asking an administrator about.